Drawing a marker at (462, 653.5) directly on a 1075x1520 A4 page image would miss the table corner that Claude identified. The Claude API reduced that page to 924x1307 for a standard-tier model, and the returned numbers describe the reduced copy. On the full-size page the correct spot is (537.5, 760.0). Python code reaches it in two steps: `to_relative_coordinates` turns the point into fractions of the resized dimensions, and those fractions are multiplied by the original width and height.

```python
import math


def count_image_tokens(width: int, height: int) -> int:
    return math.ceil(width / 28) * math.ceil(height / 28)


def resized_size(width, height, max_edge=1568, max_tokens=1568):
    def fits(w: int, h: int) -> bool:
        return (
            math.ceil(w / 28) * 28 <= max_edge
            and math.ceil(h / 28) * 28 <= max_edge
            and count_image_tokens(w, h) <= max_tokens
        )

    if fits(width, height):
        return (width, height)
    if height > width:
        resized_h, resized_w = resized_size(height, width, max_edge, max_tokens)
        return (resized_w, resized_h)

    aspect_ratio = width / height
    lo, hi = 1, width
    while lo + 1 < hi:
        mid = (lo + hi) // 2
        if fits(mid, max(round(mid / aspect_ratio), 1)):
            lo = mid
        else:
            hi = mid
    return (lo, max(round(lo / aspect_ratio), 1))


def to_relative_coordinates(
    x, y, original_width, original_height, max_edge=1568, max_tokens=1568
):
    resized_w, resized_h = resized_size(
        original_width, original_height, max_edge, max_tokens
    )
    return (x / resized_w, y / resized_h)


rel_x, rel_y = to_relative_coordinates(462, 653.5, 1075, 1520)
corner = (rel_x * 1075, rel_y * 1520)  # (537.5, 760.0)
```